A business's AI chat bot, SMS bot, phone agent or AI receptionist has a set of instructions known as its prompt. That prompt may need to be written, improved or changed. In the AI Agents for GoHighLevel plugin from MakeBox, the skill responsible for all three of these tasks is `write-agent-instructions`.